AI Fluency for students, offered on Claude Academy, teaches learners to treat AI as a thinking partner. In that role, AI enhances a student's learning and career development instead of replacing the student's own critical thinking and creativity. The course also teaches students to distinguish between using AI to do work for them and using AI to genuinely learn.